`AnalyticsChatCoworkUnifiedMetrics` is an object in the Claude platform's organization Analytics API that gives one user's activity in Chat and Cowork unified on one day. Its `chat` field holds chat activity, and its `sessions` field holds Cowork session activity. Two related objects cover activity recorded while members had Chat and Cowork unified turned on: `AnalyticsChatCoworkUnifiedChatMetrics` for chat activity and `AnalyticsChatCoworkUnifiedSessionsMetrics` for Cowork session activity.